**Q: I want Claude to call one of my own Python functions. From what I know of MCP, that means writing a server and running it as another process. Is there a lighter way in the Agent SDK?**

There is, and it needs no second process. The Claude Agent SDK for Python has custom tools: a custom tool is a Python function that you offer to Claude, and Claude invokes it as needed.

MCP is still the mechanism underneath. Custom tools are implemented as in-process SDK MCP servers, which run directly within your Python application. That eliminates the separate processes that regular MCP servers require.

To build one, mark the function with the `@tool` decorator, wrap it with `create_sdk_mcp_server`, and pass the server in the `mcp_servers` option of `ClaudeAgentOptions`. Use `ClaudeSDKClient` for the conversation, since it enables custom tools, unlike `query()`.